# Associations in the HubSpot CRM v4 API

An association links two HubSpot CRM records, such as a contact and a company. The hubspot plugin in Anthropic's GitHub repository anthropics/claude-tag-plugins, a set of plugins that connect @claude to SaaS services, documents the v4 endpoints for these links in its API reference.

In the paths, `{from}` and `{to}` are object types. `GET /crm/v4/objects/{from}/{id}/associations/{to}` lists the associated record IDs and their types, and it accepts the parameters `limit` and `after`. Creating a link can be done in two ways. `PUT /crm/v4/objects/{from}/{fromId}/associations/{to}/{toId}` takes the body `[{associationCategory, associationTypeId}]` and is idempotent, so repeating the request has the same effect as sending it once. `PUT /crm/v4/objects/{from}/{fromId}/associations/default/{to}/{toId}` takes no body and applies the default, unlabeled type. The matching removal call, `DELETE /crm/v4/objects/{from}/{fromId}/associations/{to}/{toId}`, removes all associations between the two records.

Each association type belongs to a category. `associationCategory` is `HUBSPOT_DEFINED` for built-in types and `USER_DEFINED` for custom labels. Those custom labels are created with `POST`, renamed with `PUT` and deleted with `DELETE`, all on `/crm/v4/associations/{from}/{to}/labels`.

Built-in type IDs have a direction, which means that `contact_to_company` and `company_to_contact` are different types. The plugin's reference advises discovering IDs live from `GET /crm/v4/associations/{from}/{to}/labels` when in doubt, and it gives two reasons. A stale or misremembered ID silently links the wrong records, and an account may define custom labels that a list of built-in IDs does not include.